**I'm poking around the Zoom plugin for Claude and found a file called `revenue-accelerator.md`. What is it for?**

It is an endpoint inventory for the Zoom Revenue Accelerator API. The Zoom plugin is a partner-built Claude plugin kept in the anthropics/knowledge-work-plugins repository on GitHub, and it helps with planning, building and debugging Zoom integrations. One of its skills, `rest-api`, keeps reference files, and this one sits at `partner-built/zoom-plugin/skills/rest-api/references/revenue-accelerator.md`. The file calls itself the authoritative endpoint inventory for Revenue Accelerator and says it mirrors the official Zoom API Hub OpenAPI document for that product area. In practice it is a set of tables listing each operation's HTTP method, path, summary and operation ID.